**Tried adding compaction to my regular `client.messages.create` call in TypeScript. What's the right call, and which strings does it need?**

Compaction, the Claude API feature that summarizes earlier context server-side, is in beta, so it goes through the SDK's beta namespace: `client.beta.messages.create`. Two strings are involved, and their punctuation differs. The beta name is `compact-2026-01-12`, and the edit type is `compact_20260112`.

```typescript
const response = await client.beta.messages.create({
  betas: ["compact-2026-01-12"],
  model: "claude-opus-5-6",
  max_tokens: 16000,
  messages,
  context_management: {
    edits: [{ type: "compact_20260112" }],
  },
});
```

It works on Fable / Mythos 5/5.1/5.2, Opus 4.6+ and Sonnet 4.6+. Summarizing starts automatically when input tokens reach the trigger, 150K by default. Append `response.content` to `messages` afterwards so the returned `compaction` block is sent back.